Kwame works in learning and development and has to build a new course for managers on a tight calendar. He wants to know whether AI help with planning and drafting has shortened this kind of project anywhere, without hurting the result.

Anthropic's case study on Quantium, a data analytics and AI consulting company using Claude, describes a close match. When Quantium's team developed a new leadership program, it used AI for two jobs: helping plan the curriculum and helping create the content. Development time fell from 64 days to 32 days, which is half, and the case study says high quality standards were maintained. It presents this as an example of Claude making the creation of training materials much faster at Quantium.